When the **Encryption keys** section is absent from the Claude Console because the feature is off for the organization, the people to contact are the organization's Anthropic account team. Turning the feature on is their job. The feature they enable is CMEK, short for customer-managed encryption keys, in which the key is held in a key management service such as AWS KMS, Google Cloud KMS, or Azure Key Vault.